**Q: Headers for creating a Skill on the Claude API? Anything Anthropic-specific?**

The Create Skill endpoint, `POST /v1/skills`, accepts two Anthropic-named headers: `anthropic-version` and `anthropic-workspace-id`. Both take a string, and both are optional for this endpoint. A typical curl request to the Claude API sets the version header alongside the content type and the credentials:

```bash
curl https://api.anthropic.com/v1/skills \
    -H 'Content-Type: multipart/form-data' \
    -H 'anthropic-version: 2026-10-21' \
    -H "Authorization: Bearer $ANTHROPIC_API_KEY" \
    -F 'files[]=@/path/to/file'
```

That request leaves out `anthropic-workspace-id`. The example request for Claude Platform on AWS does send it, as `anthropic-workspace-id: $ANTHROPIC_AWS_WORKSPACE_ID`, together with the same `anthropic-version` value.